Deleting the oldest image after each turn of a Claude API computer use agent has a cost: the prompt cache is invalidated just as often. Removing a group of images occasionally avoids that per-turn loss. A sensible starting schedule is to act once every 25 turns and retain the three most recent captures. The practice is called pruning older screenshots, and it is meant for models that don't have preserved thinking.